**`idleCompaction` (Claude Code setting)**

`idleCompaction` controls idle compaction, a Claude Code feature that compacts a long conversation you've stepped away from. Your next message then sends a summary instead of the whole conversation. The setting is a Boolean, defaults to `true`, and can go in any settings file: user, project, local, or managed. With `true`, Claude Code compacts only idle conversations that meet the feature's conditions, such as a context size threshold. The key requires Claude Code v2.1.290 or later.